After an update of Claude Desktop on third-party (3P) on Windows, endpoint security software may block a program that SSH remote sessions rely on. Path and file hash rules are the wrong fix, since every update changes both. Trust the publisher `Anthropic, PBC` instead. For certificate matching, export the certificate from the programs' signatures and compare its SHA-1 thumbprint with Anthropic's listed values, `0D7581D2C51C59DF686C3000C70BF543F9F6C6CB` (October 2025) and `60C2D9C51F09822FFF4F194DE9EEDB67451292D1` (October 2026). The three programs, found in the installed app's `resources` folder, are `claude-ssh-proxy.exe`, `claude-ssh-broker.exe`, and `claude-ssh-askpass.exe`.